**Q: How does a Claude Managed Agents session find out about the skills in my GitHub repo? And does it work on my self-hosted sandbox?**

Discovery happens once the session mounts the repository. At session start, the Claude Managed Agents harness (beta `managed-agents-2026-04-01`) scans the `.claude/skills/` directory at the repository root. For every skill it finds, it injects three things into the agent's system prompt: the skill's name, its description, and its path inside the sandbox.

It won't work on your self-hosted sandbox. Repository skills are discovered only on Anthropic-hosted environments, the ones whose config type is `anthropic_cloud`. Self-hosted sandboxes don't clone GitHub repositories, so the feature is out of scope there.